A support lead at a bike-rental company wrote instructions for Claude to draft replies to customer emails. Some drafts are excellent and others miss the point, and her habit is to reword the instructions on a hunch whenever a bad one appears.

The practice she needs is prompt engineering, as taught in Claude Academy's "Claude with Amazon Bedrock" course. A prompt is the text given to the model, and prompt engineering means taking a prompt that already exists and improving it so that its outputs are more reliable and higher in quality. The work has an order. She writes an initial prompt, evaluates how well it performs, and then applies engineering techniques systematically, improving the prompt step by step. Her current instructions serve as the initial prompt, so the next job is to evaluate them before changing any wording.